To get past "Branch doesn't exist yet" when opening a Claude Desktop cloud session in the Claude Code CLI, you need the name of the Git branch that the session created, because that branch has to be fetched to your computer. The name is available in the session itself, in the Code tab: click the branch name there and choose **Copy branch name**. Put the copied value in place of `<branch-name>` in these commands:

```bash
git fetch origin <branch-name>
git checkout <branch-name>
```